Arjun wants his translation server to suggest a model to the client, and he has added a key of his own, `region`, beside the model name. One client seems to act on it and another does nothing.

The object he is filling in is `ModelHint`, which the Model Context Protocol (MCP) uses in the `hints` array of `ModelPreferences` for `sampling/createMessage` requests. It declares one field, an optional string that hints at a model name:

```ts
interface ModelHint {
  name?: string;
}
```

Any other key is currently left unspecified by the spec, and each client interprets it as it chooses. That explains the differing results: `name` has a defined meaning, while `region` depends on the client. Arjun should put his suggestion in `name`. `ModelHint` is deprecated as of protocol version 2026-07-28 (SEP-2577) and stays specified for at least twelve months.